Relative paths decide where the Claude Cookbook's Python latency optimization notebook can be launched. It looks beside itself for `desk_agent/` (tasks, simulated tools, graders), `results/` (logged runs), and `assets/` (mock data), and it imports its statistics, tables, and charts from `latency_stats.py`. The Anthropic API key goes in a `.env` file created in that directory, containing this line:

```
ANTHROPIC_API_KEY=your-anthropic-api-key
```

The directory that satisfies all of this is `latency_optimization/` in the cookbooks repo, so the notebook is started from there.